**I'm setting up a database table for line items from Anthropic's organization cost report. What columns will each item have?**

In a response from Get Cost Report (`GET /v1/organizations/cost_report`, the legacy Claude API cost endpoint), every time bucket has a `results` array, and each cost item in it carries eleven fields: `amount`, `context_window`, `cost_type`, `currency`, `description`, `inference_geo`, `model`, `service_tier`, `speed`, `token_type` and `workspace_id`.

Only `amount` and `currency` are typed as plain strings; make the other nine columns nullable. For example, `description`, `cost_type` and `model` are `null` unless you group by description, and `workspace_id` is `null` unless you group by workspace. A bucket can hold several items when `group_by[]` is set. If the project is new, build against `GET /v1/organizations/analytics/cost` instead.